**Q: I found an old Claude Security plugin report from a Claude Code session and can't remember what state the code was in. Is there any record of which commit it covered?**

Yes. Look in the report's `CLAUDE-SECURITY-<timestamp>/` directory for the revision stamp, a file named `CLAUDE-SECURITY-REVISION-<commit>.json`. It records four things about the run:

* which commit was scanned
* the scan effort, meaning how deep the scan went
* whether uncommitted changes were part of the scanned tree
* how thoroughly the run was verified

A full scan works in any directory, with or without version control. If that scan ran outside version control, there was no commit to record, and the plugin stamps `UNVERSIONED` in place of the commit.